**Our agent makes Claude call a tool instead of letting it decide. Sonnet 5.6 is pitched for agentic tool use, so that carries over untouched, right?**

Don't assume so. Agentic tool use is a typical workload for Claude Sonnet 5.6 (`claude-sonnet-5-6`), but requiring the model to call a tool, known as forced tool use, is a separate matter. It is one of the request settings that can make a Claude API call to Sonnet 5.6 come back with a 400 error.

Before migrating the agent, find every place where it forces a tool call and check those requests against "Request requirements" in the Claude Sonnet 5.6 migration guide. Prefill and sampling parameters appear there as well, since they can also trigger a 400 on this model.